**Q: I hear some Claude models write "progress updates." Does that matter if I'm trimming an agent's chatter between tool calls?**

Yes. On Claude models that write progress updates, the notes an agent produces between tool calls come back from the Claude API as thinking blocks. This behavior is model-specific, and the Thinking documentation lists the models it applies to.

So before adding an instruction to drop that commentary, find out whether your target model is on the list, and read the migration guidance for that model. The instruction remains something to test either way: it suits only agents whose between-call text nobody reads, and it can cost quality because commentary can help keep the model on track during long tasks.